**Briefing: Anthropic's case for the Model Context Protocol**

**Subject.** The Model Context Protocol (MCP) is an open standard defining how large language models (LLMs) communicate with external systems. It is the foundation on which LLMs connect to tools and applications in order to access data and take actions.

**The problem.** In "What is Model Context Protocol? Connect AI to your world," dated October 31, 2025, Anthropic argued that AI models are only as good as the context they are given. The usual workaround is to copy and paste context between tabs, for instance when working in Google Drive, Slack or an IDE (Integrated Development Environment). The article described that habit as slow, manual and at risk of leaving out important context, and it offered MCP as the solution.

**What changes for the model.** According to Anthropic, MCP allows LLMs to move past chat into real-world tasks. An LLM can read an email thread and send a reply, access a codebase and deploy an update, or review a design brief and generate a first draft.

**What changes for software.** Traditional software is built for humans using web interfaces. Anthropic says that MCP supplies a parallel interface designed for AI interaction, which allows applications to become AI-native and produces better, more reliable integrations.

**What it means for agents.** Anthropic calls MCP a foundational protocol for agents. As more applications adopt it, AI agents that independently handle complex, multi-step workflows become increasingly practical, in Anthropic's view.